**My Patlytics searches in Claude have been two or three words long, like I'd type into any search box. Should I keep them short, or does it help to say more?**

Say more. Patlytics search is semantic, not keyword-based, and the Patlytics listing states that a richer description returns better results. The listing names three things worth including: how the invention works, the problem it solves, and its components. A few sentences of plain prose covering those points give the search more to match on than a short string of terms does.